**Generated file from an eval run: where to save it, and what path goes in `ref`?**

Save it to disk under the variant directory, then reference it relative to the flow root. In the Claude API eval hill-climbing workflow, a variant directory holds the files for one version of the app being tested, such as `v2`. An HTML output for case 3 could be written into `v2/out/` and attached to the assistant turn in the trace like this:

```json
{"role":"assistant","content":"...","attachments":[{"kind":"html","ref":"v2/out/case_3.html"}]}
```

Notice that the `ref` value begins with `v2/`. The path starts from the flow root, so it includes the variant directory name.